A firmware team's agent flashes test devices on a remote bench. One device hangs, and the session sits idle overnight because the code expected the API to give up at some point.

With async tools on the Claude Messages API, where a call is answered with `status: "running"` and completed later, the API measures no timeout. After Claude ends its turn with a call running, the waiting happens in the application, so set your own limit and make it longer than the slowest tool takes. When it passes, end the running calls with a `failed` result that starts with the job ID, adds any unsent output, and closes with a fixed sentence:

```json
{
  "type": "tool_result",
  "tool_use_id": "toolu_02",
  "content": "Job 31. This tool call was stopped before it finished. Its outcome is unknown.",
  "status": "failed"
}
```

The `failed` result doesn't stop the work itself, so stop it in your own code.